To estimate how long cash lasts after new hires, one-time hiring costs can be deducted from the bank balance before dividing by the updated net burn, meaning monthly gross burn less monthly revenue. In a sample case for the invented TechStart Inc, $129,000 of one-time costs leaves $9,871,000; gross burn of $590,000 against $290,000 of revenue makes net burn $300,000; and the runway, assuming no revenue growth, comes to 32.9 months. This calculation appears in `hiring_decision.md`, a sample report in Anthropic's claude-cookbooks repository.